Seven parts make up the layout that Anthropic's Small Business plugin recommends for a job posting. A post begins with an Opening Hook, moves to About the Company and then About the Role, follows with What You'll Do and What We're Looking For, includes Compensation + Benefits only when the user has supplied pay details, and closes with How to Apply. This sequence comes from the Job Post Structure Guide, which belongs to the plugin's job-post-builder skill.